**Q: Five always-on tools, forty deferred ones, prompt caching enabled on the Claude API. Which group gets the breakpoint, and does the cache survive when a deferred tool shows up?**

Put the breakpoint on one of the five always-on tools. `cache_control` breakpoints belong on non-deferred definitions, and a tool with `defer_loading: true` isn't allowed to carry `cache_control`. Deferred definitions are not part of the cached prefix.

Your cache does survive. `defer_loading: true` keeps a tool out of the initial system prompt until tool search returns a `tool_reference` for it, and tool search can load such a tool in the middle of a conversation without invalidating an existing cache entry. Any of the forty can arrive that way while the entry stays valid.